The plugin-structure skill from Anthropic's plugin-dev plugin prescribes four steps for path resolution errors in a Claude Code plugin. Replace all hardcoded paths with `${CLAUDE_PLUGIN_ROOT}`, the environment variable used for references within a plugin. Verify that paths in the manifest, `plugin.json`, are relative and start with `./`. Check that the referenced files exist at the specified paths. Finally, test the variable from inside a hook script with this command:

```bash
echo $CLAUDE_PLUGIN_ROOT
```